# Checklist: Passkeys and the "Ask every time" Mode for Claude Saved Logins

Claude's saved logins let it sign in to websites for you. They are in beta, with a gradual rollout on Pro, Max, and Ultra plans in the US. The default permission mode, "Ask every time," depends on a passkey, a credential you confirm with your face, fingerprint, screen lock, or phone. The saved password is encrypted and locked with it.

**Before your first save**
- Expect Claude to help you set up the passkey the first time you save a login.
- Decide where it will live: Apple Passwords, 1Password, or Google Password Manager.
- Pick an option that works on every device you use. Anthropic's recommendation is 1Password, or Apple Passwords for people with only Apple devices.
- Remember that a Google passkey works only in Chrome.

**Each time Claude needs the login**
- Read the site and username shown on the card.
- To approve, select "Allow once" and confirm it's you with the passkey.
- Otherwise, select "Enter manually" or "Deny."

**When planning scheduled tasks**
- Plan to respond to prompts. A scheduled task that relies on a login in this mode requires your approval every time it signs in.

**If the passkey is lost**
- Have the site's password available elsewhere, because you must enter it again.

Suppose you work on a Mac and an iPhone only. Apple Passwords fits the recommendation. Someone who also uses non-Apple devices would choose 1Password. In either case the approval covers signing in, and once Claude has signed in to a site, it can stay signed in without asking again.